A per-cell confidence score for transferred cell type labels is obtained by taking the highest prediction probability in each row. In the scANVI query-mapping workflow of the scvi-tools skill in Anthropic's bio-research plugin, where the latent representation goes into `obsm["X_scANVI"]`, both the probabilities and the labels come from one method of the query model: `query_scanvi.predict(soft=True)` yields probabilities, and plain `query_scanvi.predict()` yields labels.

```python
soft_predictions = query_scanvi.predict(soft=True)
adata_query.obs["prediction_confidence"] = soft_predictions.max(axis=1)
adata_query.obs["predicted_cell_type"] = query_scanvi.predict()
adata_query.obsm["X_scANVI"] = query_scanvi.get_latent_representation()
```